The `thinking` object in a Claude Messages API request configures thinking, which is Claude's reasoning ahead of an answer. Once its `type` is `"disabled"` or `"between_tools"`, the two values that turn thinking off, the object takes no other field. In the Anthropic Python SDK, the complete argument for a model that accepts `"disabled"`, such as Claude Haiku 5.5 at `high` effort or lower, is one key and one value:

```python
thinking={"type": "disabled"}
```